An hour before a demo, the event timeline in a coworking-space operator's admin panel is empty, and the log shows a "forbidden" response. The developer wants to know every way out.

The panel calls the Activity Feed of the Claude Platform Compliance API, `GET /v1/compliance/activities`, and the 403 message reports a missing scope, meaning a permission that the key lacks. Two fixes exist:

1. Create a new Compliance Access Key (`sk-ant-api01-...`) that includes `read:compliance_activities`. The existing key can't be amended, since its scopes are immutable after creation.
2. Use a Claude Console Admin API key (`sk-ant-admin01-...`). Its history matters: one created while the Compliance API was not enabled for the organization doesn't carry `read:compliance_activities` and fails with the same error.

With either key in the `x-api-key` header, the developer resends the request. Retrying with the old key would only repeat the 403.